**Weird usage numbers from the Claude API. A prefix I'd cached for 5 minutes was still alive, I added a new 1-hour breakpoint further down, and the old prefix wasn't billed as a read. Bug?**

That is the billing rule for mixed cache lifetimes. Cache reads are charged up to position `A`, the token count at the last cache hit. A hit on an entry that was cached with a 5-minute TTL doesn't count toward `A` when a 1-hour `cache_control` block after it is a cache miss.

For example, take a 5-minute entry at 3,000 tokens and a missed 1-hour block at 7,000, with no other hits. `A` is 0, and position `B`, the last 1-hour block after `A`, is 7,000. All 7,000 tokens are billed as 1-hour cache writes.